**Format of `key` and `scope` for Claude Tag's Google service account type**

*For `gcp_service_account_key`: is `key` a file path or a JSON object? Are scopes an array?*

Neither guess fits. In the Claude Tag API (beta, Claude Enterprise only), this credential type has two required fields, alongside `type` in `auth`.

`key` is secret and holds the contents of the Google Cloud service account's JSON key file as one string. Read the file as text without parsing it; in Python with `pathlib`:

```python
"key": Path("service-account-key.json").read_text()
```

`scope` takes at least one OAuth scope, for example `https://www.googleapis.com/auth/devstorage.read_only`. When you need several, write them together with spaces between them instead of building an array.